Platform availability for message threads covers four places, all in beta: the Claude API, Claude Platform on AWS, Claude Models on Google Cloud (Anthropic managed) and Microsoft Foundry. The feature belongs to the Messages API, where it keeps a conversation on the server for a short time so that later requests carry only new messages. Claude Managed Agents has something called session threads, which is a different feature despite the shared word.